So that downstream code can handle both v2-style and v3-style Zoom Phone payloads, a service can choose the row list with a single chained expression:

```javascript
data.call_history || data.call_logs || []
```

Here `data` is the parsed JSON response. The `call_history` field is preferred, `call_logs` is used when that one is missing, and the final `[]` gives the code an empty array otherwise. This normalization step appears in `getCallHistory`, within the Phone API Service Pattern example of the Zoom plugin in Anthropic's knowledge-work-plugins GitHub repository.